**Q: How do I get live git output into a slash command prompt in Claude Code?**

Use bash execution: an exclamation mark followed by a shell command in backticks runs that command and includes its output in the prompt. The pattern in Anthropic's command-development skill (plugin-dev toolkit) pairs it with `allowed-tools: Bash(git:*)` in the frontmatter, the field that restricts tool access:

```markdown
---
description: Show Git status
allowed-tools: Bash(git:*)
---

Current status: !`git status`
Recent commits: !`git log --oneline -5`
```

This example embeds two outputs. The result of `git status` follows the label "Current status:", and the result of `git log --oneline -5` follows "Recent commits:".